A hotel-booking chatbot has services in Python, TypeScript and C#, and a shared setup convention hands every Claude API client both an API key and an authentication token. The team wants to know whether that habit survives the upgrade to API version `2026-10-21`.

It doesn't. Python SDK v1, TypeScript SDK v0 and C# SDK v12 sent both when a client had both, each in its own header: the key in `X-Api-Key` and the token in `Authorization`. In the SDK versions for `2026-10-21` (Python 2.0.0, TypeScript 1.0.0, C# 13.0.0), the key and the token share `Authorization`, so a client holds exactly one credential.

Each service picks one. A token-based Python service drops the key:

```python
# Before: sent both
client = Anthropic(api_key=key, auth_token=token)

# After
client = Anthropic(auth_token=token)
```